**Why a tool clearing threshold should be high**

Cached content that follows an edited point in a Claude API conversation can no longer be read from the prompt cache once the edit is made. An agent that clears tool results often therefore loses its cache often. Keeping clears rare is the remedy, and the setting that controls it is the token trigger on `clear_tool_uses`, an edit in context editing (beta `context-management-2025-06-27`). Choose a value large enough that the edit seldom fires.